Kwame is an Owner of his company's Claude Enterprise organization. To keep Claude out of unapproved Slack channels, he flipped the first off switch that he saw in the admin settings. Soon the engineering team reported that Claude had stopped working in their approved channel as well.

He used the wrong one of two switches. The switch at the very top of Claude Tag settings turns Claude off in approved channels too. For limiting Claude Tag to approved channels, the correct control is on the **Slack** page in Claude Tag settings, at the top of the **General** tab.

Kwame turns that second switch off instead, then resets workspaces and channels with their own setting, because they stay on. His approval system uses the beta Claude Tag API to set `enabled` to `true` for approved channels. One-to-one DMs, guest channels and shared channels need further steps.